For a primary endpoint with a binary outcome, such as treatment success, the results to report are an odds ratio with 95% CI, a p-value from a Wald or likelihood ratio test, a risk difference and a relative risk. A chi-square test is an alternative analysis, with Fisher's exact test used when counts fall under 5. The main method, according to the clinical-trial-protocol skill in Anthropic's anthropics/life-sciences repository, is logistic regression of this form:

`logit(P[success]) = Intercept + Treatment + [Covariates]`